**Seeing the judge's verdicts first**

A rubric can read well on paper and still lead an LLM grader to score the wrong things. For that reason, whoever will make decisions from an eval of a Claude application should always be shown real outputs alongside the grades that the model gave them, and only afterward treat the rubric as fixed. Omitting that look leads to the failure mode known as over-trusting a model judge.